A backend engineer at an events agency has finished the Zoom Marketplace setup and now asks in what order his running program should do things to follow one conference session live.

The guide "Retrieve Meeting Details and Subscribe to Events" in the Zoom plugin for Claude (anthropics/knowledge-work-plugins) lays out a three-step runtime phase for its REST API + WebSockets pattern:

1. Call `GET /meetings/{meetingId}` to get the meeting details. The plugin's `zoom-rest-api` skill covers this.
2. Connect to `wss://ws.zoom.us/ws?subscriptionId=...` and authenticate with a Server-to-Server (S2S) OAuth access token. The `zoom-websockets` skill covers this.
3. Receive events over the WebSocket and filter them by meeting ID in the message handler.

The third step includes filtering because a Zoom WebSocket subscription is account-level: it carries events for every meeting in the account, and the code has to pick out the session he cares about.